**Public code channels and environments in Claude Tag**

A code channel is a Slack channel dedicated to one piece of work. In Claude Tag, a public code channel that has no **Environment** setting of its own takes the **Environment** setting of the channel it was started from. An environment supplies a session's setup script, environment variables and network access level. This inheritance belongs to the first step of Claude's environment lookup, ahead of channel rules and the workspace's setting.